CI pipelines, on-premise clusters and service applications can all reach the Claude API without static keys. A GitHub Actions workflow presents its Actions OIDC token, while a self-managed or on-premise Kubernetes cluster supplies projected service-account tokens. Okta service applications use the client-credentials flow. Workloads with SPIFFE JWT-SVIDs can take them from SPIRE, another conformant issuer, or Idira Secure Workload Access. Each of these identity tokens is traded for a short-lived Anthropic access token through Workload Identity Federation.